# Pairing session: a C# service that reports Claude Enterprise project spend

Dana and Luis were extending a C# service that pulls cost by claude.ai project and project tag from the Usage and Cost Analytics API. That grouping is in beta and requires a Claude Enterprise organization with access to project tags.

**Luis:** The JSON sample has `claude_project_id`, and the compiler rejects it.

**Dana:** The SDKs rename fields. C# and Go share one set: `ClaudeProjectID` on a report row, `ProjectID` and `ProjectName` in the name lookup response, plus `TimeBucketWidth`, `Amount`, `Usage` and `Cost`.

**Luis:** The mobile backend team writes Java, and the intranet is PHP. Same names?

**Dana:** Close to each other, with one trap. Java has `claudeProjectId` and `projectId`, while PHP capitalizes both letters in `claudeProjectID` and `projectID`. Both use `projectName` and `timeBucketWidth`.

**Luis:** Engineering also wants token counts per project. Is that a different query?

**Dana:** A different endpoint with identical parameters. Send them to the usage endpoint, then read `Usage` on each row where the cost code reads `Cost`. The range is capped at 31 days there too.

**Luis:** How do we test that the grouped cost report is complete?

**Dana:** Issue the request a second time without `claude_project_id` and without `tags.claude_project[cost_code]` in the group-by values. One row comes back, totaling the entire range. Sum `Amount` over all grouped rows, from every page, and compare the two.

**Luis:** Exact equality?

**Dana:** Allow for rounding in the last few decimal places. The amounts are decimal strings in cents, so `"86400.000000"` means $864.00. A larger gap needs investigating before anyone is charged.